**`BetaManagedAgentsMcpOAuthRefreshUpdateParams`: the innermost builder of a rotation**

`BetaManagedAgentsMcpOAuthRefreshUpdateParams` holds the new refresh token when Java code rotates an MCP OAuth credential in a Claude Managed Agents vault (beta), the store for MCP server credentials. It is the innermost of three layers in the Anthropic Java SDK: it goes to `.refresh(...)` on `BetaManagedAgentsMcpOAuthUpdateParams`, which goes to `.auth(...)` on `CredentialUpdateParams`.

```java
var refresh = BetaManagedAgentsMcpOAuthRefreshUpdateParams.builder()
    .refreshToken("xoxe-1-new-...")
    .build();
var auth = BetaManagedAgentsMcpOAuthUpdateParams.builder()
    .accessToken("xoxp-new-...")
    .expiresAt(OffsetDateTime.parse("2026-05-15T00:00:00Z"))
    .refresh(refresh)
    .build();
var params = CredentialUpdateParams.builder().vaultId(vault.id()).auth(auth).build();
```